Subframe designs can be turned into code by a coding agent, which implements them in the user's own codebase. The Claude marketplace listing for the Subframe plugin says this works in any frontend stack and names React, Vue and plain HTML as examples. Styling in the implemented code can use either Tailwind or CSS.